Working from handwritten notes, a freelance developer named Kofi is rebuilding a Slack assistant for a new client. He has fetched the current code, but the setup command in his notes no longer exists.

His notes describe the old claude-cookbooks version of the Slack × Claude Managed Agents app. In Claude Managed Agents, Anthropic's hosted runtime for stateful, tool-using agents, you define an agent and a sandboxed environment once and then run them in sessions. The old `bun run setup` command is gone from the version in `anthropics/claude-quickstarts`.

In the claude-quickstarts version, the agent and environment are defined in YAML files matching `agents/slack-assistant/*.yaml`. They are created with a shell script and the `ant` CLI, a command-line tool:

```
./agents/setup.sh
```

Kofi reads the YAML files to see the definitions and puts this script in his notes in place of the old command.